**Tool reference: the Adaption plugin for Claude**

The Adaption plugin, found in the Claude marketplace, links Claude to an Adaption account. With it, a user prepares training data and fine-tunes models through conversation, from importing, adapting, augmenting, translating and generating data to launching and monitoring training runs. Its listing names 18 tools, which can be sorted into three groups.

| Group | Count | Tools |
|---|---|---|
| Creating and transforming datasets | 8 | `import_dataset`, `run_dataset_adaptation`, `augment_dataset`, `translate_dataset`, `localize_dataset`, `combine_datasets`, `generate_dataset`, `list_invent_domains` |
| Inspecting datasets | 5 | `list_datasets`, `get_dataset`, `get_dataset_status`, `get_dataset_evaluation`, `get_dataset_export_links` |
| Fine-tuning | 5 | `list_training_models`, `recommend_autoscientist_hyperparameters`, `create_autoscientist_run`, `get_autoscientist_run`, `list_autoscientist_runs` |

The first group is the largest. Seven of its tools create or change a dataset: import, adaptation, augmentation, translation, localization, combination and generation. The eighth, `list_invent_domains`, takes its name from Invent, the synthetic data generation feature.

Every name in the inspection group begins with `list_` or `get_`. One tool lists datasets. The other four retrieve a dataset, its status, its evaluation or its export links.

Four of the five fine-tuning names contain "autoscientist", after the AutoScientist training runs that the plugin launches. They cover recommending hyperparameters (the settings for training), creating a run, getting one run and listing runs. The remaining tool is `list_training_models`, matching the ability to browse available base models.